**Q: Claude Platform on AWS is a cut-down version with only some of the models, right?**

No. According to Anthropic, Claude Platform on AWS gives access to the full Claude Platform, with the native Claude experience and the full suite of Claude models and capabilities on AWS. It is one of two Claude API options on Anthropic's "Claude on AWS" page, the other being Claude on Amazon Bedrock. The AWS side of Claude Platform on AWS is how customers sign in and pay: it uses AWS-native authentication and billing. Anthropic also lists "dual commitment retirement" as part of the offering, alongside the native authentication and billing.